Contents already read with `File.read("/path/to/file")`, or held in a `StringIO`, can go straight into the `file:` argument when uploading through the Anthropic Ruby SDK. Sometimes the upload also needs a specific file name or content type that you pick yourself. In that case, wrap the contents and supply `filename:`, `content_type:` or both, using `Anthropic::FilePart.new`.

```ruby
anthropic = Anthropic::Client.new
contents = File.read("/path/to/file")

part = Anthropic::FilePart.new(contents, filename: "notes", content_type: "...")
file_metadata = anthropic.files.upload(file: part)
puts(file_metadata.id)
```